A product manager at a recruiting-software startup promised a large customer that its recruiters could reach the startup's Model Context Protocol (MCP) server with their company login. The server uses Scalekit for authorization, and she needs to know what it takes to turn this on.

The capability she wants is the MCP Enterprise-Managed Authorization extension. The customer's identity provider issues an ID-JAG (Identity Assertion JWT Authorization Grant), and the MCP server's authorization server accepts it and returns an access token. Scalekit accepts ID-JAGs through Cross App Access (XAA).

Access is gated in two ways. The support is in early access on Scalekit's Enterprise plan, and Scalekit enables XAA per workspace on request. She confirms that the startup is on the Enterprise plan, then asks Scalekit to enable XAA for each workspace that needs it.